An endpoint engineer already maintains a device policy for the Claude Desktop app. Asked to restrict which remote machines the app may reach, he adds the rule to that same policy, since it concerns Desktop. Nothing changes for his users, who sign in with a Claude account.

Two policies are easy to confuse here. Claude Desktop's device management policy is separate from Claude Code's mobile device management (MDM) policy. With a Claude account, Desktop ignores `sshConfigs`, `sshHostAllowlist` and `disableDesktopLocalSessions` when they appear in Desktop's own policy, so he should keep them out of it.

The keys belong in Claude Code's managed settings on each computer. That is the `com.anthropic.claudecode` managed preferences domain on macOS or the `HKLM\SOFTWARE\Policies\ClaudeCode` registry key on Windows, or the managed settings file when the computer has no MDM policy for Claude Code.